**Events between consent and first dose**

A health problem that appears after a participant gives informed consent but before the first dose raises the question of where to record it. Such a pre-treatment adverse event is captured as a baseline condition, that is, as medical history, under the Step 4 guidance of Anthropic's clinical trial protocol skill. That same guidance leaves a choice for the protocol to state explicitly: adverse event collection opens either at informed consent or at the first dose of the study intervention.